An investment analyst covering cosmetics asks whether a leading beauty company considers its AI build-out finished or just begun. In its Claude Platform case study, L'Oréal saw agentic AI, meaning systems in which AI agents carry out and coordinate tasks, as still in early stages within the company. That was its view even with Claude already orchestrating 15+ specialized agents for conversational analytics. L'Oréal planned to expand its agentic capabilities and to deepen its partnership with Anthropic, in order to maintain its position as a Beauty Tech leader in the competitive cosmetics industry. Thomas Menard, Head of Agentic Platform and LAB at L'Oréal, said: "The rise of Agentic is starting to be built and we count on Anthropic models to put us at the forefront of Beauty Tech."